**Planning in a conversation, finishing as a task**

Marisol runs a small catering business. She talks through menus with Claude in conversations, and she also hands Claude tasks. She wonders whether those two ways of working draw on separate recollections of her business, and whether she has any say over what is kept.

A Claude changelog entry answers both questions. It announced that Memory, the feature through which Claude remembers things, works across chat and Cowork in the cloud. Chat is where Marisol holds conversations, and Cowork is where she moves when she has a task. The entry's title adds the second point: "you decide what is in it." To exercise that control, Marisol opens Settings > Your Claude, where everything Claude remembers is listed under Topics, and edits or deletes any item.